# Pre-cutover checklist: finding every Claude Opus 4.5 dependency

Anthropic deprecated Claude Opus 4.5 on November 23, 2026, which means the model kept working but received a retirement date. Work through these checks before closing the migration ticket.

**Search for both spellings of the ID.** The notice for `claude-opus-4-5-20251101` included `claude-opus-4-5`, which names the same model without a date. The September 30, 2026 notice treated `claude-sonnet-4-5-20250929` and `claude-sonnet-4-5` the same way. A search on the shared prefix catches the dated and dateless forms:

```bash
grep -rnE "claude-(opus|sonnet)-4-5" .
```

**Write the platform next to each match.** The deadline for Claude Opus 4.5 depends on where the request goes:

- The Claude API, Claude Platform on AWS and Claude Models on Google Cloud (Anthropic managed) were scheduled for January 22, 2027.
- Microsoft Foundry was scheduled for February 22, 2027 only where the Azure subscription sent the model requests before January 22, 2027. Every other subscription got January 22, 2027.
- Amazon Bedrock and Claude Models on Google Cloud (Google managed) are partner-operated, so look up the dates they set.

**Read the Google Cloud label carefully.** The Anthropic managed and Google managed offerings have similar names but follow different schedules.

**Apply the listed changes.** The Claude Opus 5.6 migration guide sets out the changes required for `claude-opus-5-6`. If the destination is `claude-opus-5-5`, the option for organizations that can't meet Claude Opus 5.6's data retention requirement, expect most of the guide to carry over, and verify which items don't.

**Test early.** Run your application against the replacement well ahead of the earliest date on your list.